**Relative paths in a dynamic workflow prompt**

Relative paths are how the Claude Cookbook's fact-check prompt asks Claude to refer to files in a Claude Code dynamic workflow. The Python Agent SDK sets the working directory through `cwd=str(WORKSPACE)` in `ClaudeAgentOptions`, and the workflow's subagents work in that directory. The prompt says so and applies the rule to both the orchestration script and the prompts given to agents:

```text
The working directory is already set to the folder containing these files. Refer to
every file by relative path (e.g. investor_update.md, sources/monthly_sales.csv) in
the script and in agent prompts; do not embed absolute paths.
```